**What the Statsig connector for Claude can inspect**

The Statsig connector for Claude, a plugin on the Claude marketplace, lets users inspect four kinds of resources in a Statsig project: feature flags, experiments, dynamic configs, and metrics. Users can find a resource by its name, review targeting and configuration history, and retrieve experiment results where those results are available. Which tools are offered for this depends on the user's access and the project's configuration.